**The role list on my Anthropic RBAC group came back as null in Terraform. So the group simply has no roles, correct?**

Not necessarily, because `null` means something different from an empty list. On the `anthropic_rbac_group` resource of the Anthropic Terraform provider, `role_ids` is the read-only list of RBAC Role IDs attached to the group. A `null` value there means that role data was temporarily unavailable, so it tells you nothing about whether the group has roles.

Retry to tell the two cases apart. An empty list is what shows that no role IDs are attached, while `null` only reflects the temporary lack of data.